**Anthropic's policies for governmental requests**

Anthropic's policies for handling governmental requests for user information cover how the company deals with a government asking for information about its users. They are the place to look for more detail beyond the basic rule on disclosure, which is that Anthropic PBC discloses account records solely in accordance with its Terms of Service and applicable law. Law enforcement agents authorized to gather evidence for an official investigation send their requests for records to Anthropic by email.